**Q:** I'm turning the Claude sign-in button into a template partial. What's the structure, and in what order do the pieces go?

**A:** Anthropic's sample for Claude Platform OAuth (beta) is one anchor with the class `claude-button`. Inside it, the inline Claude logo SVG comes first and the words second:

```html
<a class="claude-button" href="/auth/claude">
  <svg xmlns="http://www.w3.org/2000/svg" viewBox="0 0 24 24" width="20" height="20" aria-hidden="true">
    <path fill="#D97757" d="..."/> <!-- logo path data shortened -->
  </svg>
  Sign in with Claude
</a>
```

The `href` is your back end's route that starts the sign-in. This markup isn't enough alone: it relies on the Claude button CSS, a `<style>` block that goes in the page's `<head>`, to display correctly.